The operating system's secret store is the preferred home for long-lived secrets used by local Model Context Protocol (MCP) servers, where your MCP client supports referencing it. Examples are macOS Keychain, Windows Credential Manager, and the freedesktop Secret Service on Linux. It keeps those secrets out of plaintext client configuration files, which matters because the files sit at a known, predictable location on disk.